Working on a translation-workflow product, a developer opens the Claude Platform page about email alerts for a server that her company would host itself, and she sees a note about access. She wonders whether there is a sign-up form she missed.

The product in question is self-hosted Claude Managed Agents, and access to it is requested by contacting the company's Anthropic account team. That request is her next step if her company has not been granted access yet.

There is a second possibility to rule out. A colleague may have arranged access earlier for a Claude Console organization that she belongs to. In that case, she signs in to the Claude Console at https://platform.claude.com, switches to the organization that has access, and reloads the page.